A recruiter at a three-person staffing agency has a long spreadsheet of prospective clients and wants the missing details filled in. Her data service bills by usage, and she does not want credits spent without warning.

Anthropic's small-business plugin covers this in `shared/connector-neutrality.md` under the line "Metered connectors say the price before spending." Lead-data connectors, listed as Apollo and Clay, charge credits per enriched row, where enriching means adding data to a lead's record. A skill that uses one is told to name the row count and ask once per run before enriching. The recruiter should therefore see how many rows are involved and get a single question for the run, not one per row. The file calls this "an approval gate, not a ranking": asking first concerns the spending and does not place one lead-data vendor below another.